**`JoinParam4WithoutLogin`: number and string fields**

`JoinParam4WithoutLogin` is a structure in the Zoom Meeting SDK for Windows. The partner-built Zoom plugin in Anthropic's knowledge-work-plugins repository shows it with a `UINT64` meeting number and eight string fields of type `const wchar_t*`, which cover names, the password, keys and tokens. Its boolean options are left out of this excerpt:

```cpp
UINT64 meetingNumber;               // Meeting number
const wchar_t* userName;            // Display name
const wchar_t* psw;                 // Meeting password
const wchar_t* vanityID;            // Personal link name
const wchar_t* customer_key;        // Customer key
const wchar_t* webinarToken;        // Webinar token
const wchar_t* userZAK;             // Zoom Access Key
const wchar_t* app_privilege_token; // App privilege token (for raw data)
const wchar_t* onBehalfToken;       // On behalf token
```